A tool name beginning with `caffeine_chat_` marks a chat or session tool. Session-named examples are `caffeine_chat_start_session`, `caffeine_chat_resume_session`, `caffeine_chat_detach_session`, `caffeine_chat_watch_session`, `caffeine_chat_session_status` and `caffeine_chat_session_transcript`. Others sharing the prefix include `caffeine_chat_send`, `caffeine_chat_reply`, `caffeine_chat_submit_form` and `caffeine_chat_tail`. These tools are part of the Caffeine connector, which is listed in the Claude marketplace and lets Claude work with Caffeine, an AI app builder that turns plain-language descriptions into web apps.